**The self-hosted runner flag `--use-anthropic-git-proxy`**

`--use-anthropic-git-proxy` is a flag of the Claude Code self-hosted runner. Two things about it changed in version 2.1.267, released on September 9, 2026. First, the flag started being reported to the server when the runner registers. Second, a warning started being printed for each session that still clones through the legacy git proxy, so the warning appears per session.